Revising quotes takes more of an estimator's time than writing first drafts does, according to the `revisions.md` reference in Anthropic's Claude for Manufacturing plugin. That claim explains a design choice in the plugin. Handling revisions, which the file titles "The negotiation loop", is built into the core behaviour of the `quote-build` skill instead of being left as a follow-up feature.